**Decision Guide: Trusting the Supermetrics Claude Connector With Client Work**

An agency weighing AI for client reporting faces a specific cost: a wrong number in a report is expensive, since someone spends real budget on it. That risk kept many agency teams away from AI for client-facing work, according to Anthropic's case study of Supermetrics. The points below show what the case study says about each concern with the Supermetrics Claude connector, which brings live marketing data into a conversation with Claude.

**If the concern is accuracy:** Supermetrics put accuracy and consistency first in every round of model testing. At the agency Layer, digital marketing strategist Morten Kleven validated Claude's output on live marketing data for weeks before client rollout and said, "I have not found a single hallucination or incorrect data point." That finding is one agency's report of its own validation.

**If the concern is tracing a figure:** when Claude calls Supermetrics tools, the server sends back normalized data from hundreds of marketing sources, with source, timestamp and transformation logic attached. Claude bases its reasoning and recommendations on those answers.

**If the concern is unwanted changes:** campaigns are created paused, approval levels can be set per account, and an approval page lets stakeholders approve or reject each change. These guardrails were designed up front, not added after testing. In the words of co-CEO Mikael Thuneberg, "The system should never take an action that could surprise the user."

**If the concern is providers and data retention:** at the time of the case study, Supermetrics accessed Claude Sonnet 5 and Opus 5 through Google Cloud's Agent Platform and held zero-retention agreements with its model and cloud providers.